Priyanka maintains a service that drives Claude Code non-interactively with `claude -p`. One of her hooks defers a tool call, and later her service picks the conversation back up. She does not want the postponed call to fire just because the session was reopened; her host program should decide that.

Claude Code 2.1.328 introduced an environment variable for exactly this. `CLAUDE_CODE_DISABLE_DEFERRED_TOOL_RESUME` lets a host prevent `claude -p --resume` and `--continue` from executing a tool call that a hook had deferred. Priyanka sets the variable in the environment her service uses to launch Claude Code, and reopening a session through either `--resume` or `--continue` leaves the deferred call unrun.